Sixty-four thousand tokens is the fallback output cap for agents built on the Claude API, and it doubles as the published starting point when effort is set to `xhigh` or `max`. Being a fallback, it gives way to any model-specific recommendation. A developer about to configure an agent should first read what the Effort parameter documentation says about the target model, use the number found there if there is one, and otherwise write 64,000 into the request's `max_tokens` field.